A skill that bundled compiled Python or Node libraries became saveable, though with a caution, in third-party (3P) deployments once Claude Desktop v20.10192.0 shipped on 2026-12-29. Cautions stopped appearing for most databases and Office files, and plugins uploaded by people came under scanning too. All three changes belonged to the security scans controlled by `skillScanningEnabled`.